A team building a blog-drafting assistant has a `write_file` tool that receives whole articles. While Claude generates the article, the stream goes quiet for minutes, because the Claude API buffers and validates each tool-input parameter before sending it. Eager input streaming turns that buffering off for one tool, so fragments arrive as they are generated. The SDK tool runners (beta), which run the tool loop for the developer, pass the setting through.

In Python it goes on the decorator:

```python
@beta_tool(eager_input_streaming=True)
def write_file(path: str, contents: str):
    ...
```

In TypeScript, `betaZodTool()` and `betaTool()` accept `eager_input_streaming` as an option in `@anthropic-ai/sdk` 0.136.0 and later. A project pinned to an older version spreads the tool into a new object and adds the field:

```ts
const tool = { ...betaZodTool({...}), eager_input_streaming: true }
```

The setting matters only when the runner streams, since non-streaming requests ignore it.